**Deferrable gaps versus downstream blockers in Claude for Manufacturing time setup**

The `onboarding` skill of the Claude for Manufacturing plugin collects time settings for a plant: each system's timezone, each site's shift pattern, and what counts as planned production time. The skill follows a rule that setup never blocks, and its time-configuration reference sorts missing answers into two groups consistent with that rule.

| | Deferrable | Effectively blocking downstream |
|---|---|---|
| What falls here | An untested offset, a missing planned-production-time definition, a second site's shift pattern | A naive data source with no declared timezone |
| During onboarding | Setup continues | Setup completes |
| Afterwards | Each item goes on the gaps list, with the affected skills named | A skill asked to correlate that data is told to refuse and report the alignment gap |

Some terms need defining. An offset is untested when the self-check, which compares one event's timestamps across two systems, has not confirmed the declared zones. Planned production time is the denominator of OEE availability. A naive data source is one whose timestamps are bare local times with no offset or zone suffix, and such times cannot be safely compared to anything until a zone is declared.

The refusal in the second column comes from the plugin's shared `absent-is-not-zero.md` rule. Without a declared zone, a correlation would be one nobody can trust, so the skill is directed to report the gap instead of producing it.

In neither column does onboarding halt. The reference puts the distinction in two sentences: "Onboarding does not stop. The skill that would produce a wrong answer does."